Transparency log requests in the Claude Compliance API can return 404 `not_found_error` with the bare message `Not found` even though the key is valid. On these endpoints the response can mean that no log exists which this key can read. That differs from the general meaning of the same body, which is an unauthenticated request or a path that does not exist.